The owner of a pottery studio wants to promote her best-looking mug this week. Only two are left on the shelf, and if the post does well they will be gone within the hour.

For a store connected through Shopify, the social-content-engine skill in Anthropic's small-business plugin makes stock part of choosing what to post. It uses the field `variants[].inventory_quantity` to decide whether to feature a product at all. Claude is told to skip anything out of stock, and also anything with inventory too thin to survive the post working. The skill gives its reason in one line: "A sold-out product featured on a Tuesday is a customer complaint on Wednesday." Picking products worth posting is the first step in turning a product into a post, so the studio's stock numbers are checked before any image or caption work begins.